A comic artist is about to post a six-panel strip and a short audio clip on Tumblr. Some of his followers use screen readers and some cannot hear the clip, and one panel may need a content label. He wants a check before it goes out.

The skill for this is tumblr-accessibility-review, one of the 14 Agent Skills in Tumblr Posts Skills - Automations.app, a plugin listed in the Claude marketplace. The listing says that it reviews Tumblr text and media for five things: accessible structure, alt text, transcripts, contextual tags and applicable mature-content labels. In his case, alt text is the written description of each panel, and the transcript is the text version of the audio. The mature-content check concerns labels where they apply, which matches his doubt about the one panel.

He can get the skill through the "Add to Claude" link on the plugin's page at claude.com.